**What skills provide**

Skills supply Claude with four things, as listed by the skill-creator guide in the plugin-dev plugin (anthropics/claude-plugins-official). The first is specialized workflows, meaning multi-step procedures for specific domains. The second is tool integrations, which are instructions for working with specific file formats or APIs. Third comes domain expertise: company-specific knowledge, schemas and business logic. The fourth is bundled resources, namely scripts, references and assets for complex and repetitive tasks.